**Q: Every quarter we need a spreadsheet, slides and a written report on the same numbers. What's a sensible way to automate that with Claude Skills?**

Chain the Skills in a pipeline, one document format per step. The Claude Cookbook notebook "Claude Skills for financial applications" (October 15, 2025; Anthropic Python SDK 2.0.0 or later, model `claude-sonnet-5-5`) presents this as a production-ready pattern for automating complex reporting workflows with optimized token usage. Its steps run in this order:

1. The `xlsx` Skill creates an Excel analysis with calculations and charts.
2. The `pptx` Skill creates a PowerPoint summary of the insights.
3. The `pdf` Skill creates formal PDF documentation.

Each step is a separate call with its own prompt. The notebook lists consistent data across documents and scalability to multiple report types among the benefits, and it expects 2-3 minutes for the complete pipeline.